**Q: We gave a few hundred employees Claude Enterprise a quarter ago, and leadership keeps asking whether anyone's really using it. Is there somewhere I can look without writing code?**

Open the Analytics dashboard in claude.ai, at claude.ai/analytics. It shows how people use Claude in a Claude Enterprise organization, the kind of organization meant for Claude apps such as claude.ai.

The Usage and Cost pages in the Claude Console answer a different question. They show what a Claude Console organization, the kind used for building with the Claude API, uses and spends. If you decide later that you do want reports from code, the Analytics APIs can report how people use Claude in Claude Enterprise.